A music school's scheduling assistant should run some of Claude's requested lookups only when a teacher's calendar is open for booking. The developer needs control of each exchange and wants the basic shape of the Go program.

Conditional execution like this calls for a manual tool-use loop on the Claude Messages API. With the Claude Go SDK (`github.com/anthropics/anthropic-sdk-go/v2`), create a client with `anthropic.NewClient()`, start the history with one user message, and call `client.Messages.New` on every iteration of a `for` loop, sending the current history and the tool list each time.

```go
client := anthropic.NewClient()
messages := []anthropic.MessageParam{
    anthropic.NewUserMessage(anthropic.NewTextBlock("Find a cello slot on Friday.")),
}
for {
    resp, err := client.Messages.New(context.Background(), anthropic.MessageNewParams{
        Model:     "claude-opus-5-6",
        MaxTokens: 16000,
        Messages:  messages,
        Tools:     tools,
    })
    if err != nil {
        log.Fatal(err)
    }
    messages = append(messages, resp.ToParam())
    // check resp.StopReason, run tools, append results
}
```

Here `tools` is a `[]anthropic.ToolUnionParam`. Without such special needs, the beta tool runner is the recommended choice.